Will Claude stay off in a channel after your Terraform configuration disables it through the Claude Tag API (beta, Claude Enterprise organizations only)? That depends on one organization setting. Without it, a person can switch Claude on in claude.ai, and that change holds up to the moment your configuration writes the value once more. With it active, claude.ai refuses the person's change. The deciding setting is Claude Tag read-only mode.